**Remembering a follow-up versus remembering tomorrow**

Ask a follow-up question and an agent built on the Claude Agent SDK for Python already has the context, with nothing to switch on. This within-session memory comes from `ClaudeSDKClient`, which keeps the conversation history for as long as it is connected. Recalling preferences after the terminal is closed and the program is run later is cross-session memory, and it requires a persistence layer. Anthropic's Agent SDK workshop adds that in Stage 3, under the setting `ENABLE_MEMORY`.